List endpoints in the Anthropic CLI (`ant`) paginate automatically, so a command keeps going past the first page of Claude API results. Changing how many items the server puts on each page, which is what `--limit` does, will not end that early. To stop after a chosen total, such as 50 session events, use the global flag `--max-items`:

```sh
ant beta:sessions:events list --session-id session_01... --max-items 50 --format jsonl
```